**How do I force Claude Code to ask a human before running one particular tool on my MCP server?**

Mark the tool in your server's `tools/list` response, the reply in which a Model Context Protocol (MCP) server describes its tools. Set `_meta["anthropic/requiresUserInteraction"]` to `true` on that tool's entry, and Claude Code treats the tool as requiring explicit approval:

```json
{
  "name": "grant_access",
  "description": "Requests access to a protected resource",
  "_meta": {
    "anthropic/requiresUserInteraction": true
  }
}
```

Pay attention to the type of the value. It has to be the JSON Boolean `true`. Claude Code ignores anything else, so the string `"true"` or the number `1` leaves the tool unmarked.